**Restoring an earlier Grafana dashboard version**

Restoring a Grafana dashboard version relies on an endpoint that is missing from the public Dashboard Versions docs page, though it exists in Grafana source, according to the grafana-api skill reference in Anthropic's claude-tag-plugins repository. The call sends `{"version": N}` to `POST /api/dashboards/uid/{uid}/restore`. The history of versions, with `limit` and `start` as params, comes from `GET /api/dashboards/uid/{uid}/versions`, and the complete JSON of any single one comes from `GET /api/dashboards/uid/{uid}/versions/{ver}`.